The SDK computer toolset, a beta class in Claude's Python and TypeScript SDKs for `computer_toolset_20260801`, splits the work of desktop automation between the SDK and the developer. The developer supplies a driver, either one from a partner or one written in Python or TypeScript, and passes an approval callback. The SDK runs the loop and invokes that callback. It is the suggested starting point for the computer use tool, unless the application handles Claude's tool calls itself.